**ant CLI: command to output my token?**

*Logged in already. Need the access token itself for another HTTP tool. Which command, and whose token do I get?*

Run this:

```bash
ant auth print-credentials --access-token
```

The `ant` CLI prints the access token that belongs to its active profile, so the token you receive depends on which profile is active when you run the command. Give that value to your HTTP tool as a bearer token in the `Authorization` header when calling the Claude API, and keep it out of `x-api-key`, which is only for API keys. To check the organization and workspace you are logged in to, run `ant auth status`.